**Q: My error handler for the Claude API checks whether the message text contains "rate limit". Is that fine?**

No, switch to the SDK's typed exception classes. The Claude API SDKs map HTTP status codes to specific exception classes, and those classes should always be used in place of string matching on error messages. A 429 response, for example, becomes `RateLimitError` in the Python, TypeScript and Ruby SDKs, `RateLimitException` in Java and PHP, and `AnthropicRateLimitException` in C#. Catching the class tells you which status came back without parsing any text. In Python it looks like this:

```python
try:
    msg = client.messages.create(...)
except anthropic.RateLimitError as e:   # 429 - back off and retry
    ...
```